Priya runs engineering at a logistics company, and she has noticed that a payments service and a throwaway internal dashboard get the same depth of automated feedback on pull requests. She wants one sensible baseline for the whole company and closer attention on a few codebases.

Claude Code Review handles this with the review level, which sets how thorough each review is. A more thorough review costs more, so the level is also a spending choice. An Owner or a Claude Ship admin of the Claude organization opens **Organization settings > Claude Ship** on claude.ai and sets one default level for the organization. The same page lets them override that default for individual repositories. Priya, who holds the Owner role, can keep the organization on one level and raise it only for the payments repository, paying the higher cost there alone.